Yuki's stylesheet for a budgeting widget has doubled in size. Every color rule exists twice, once for light mode and again under a `[data-theme="dark"]` selector, and the two copies keep drifting apart. The widget is an MCP App, shown by Claude in a sandboxed iframe, and it already references Claude's host style variables.

The second copy can go. Claude's token values are written with the CSS `light-dark()` function, so each `--color-*` variable carries both variants. After `applyDocumentTheme` from `@modelcontextprotocol/ext-apps` has set the root `color-scheme`, every such variable resolves to the matching variant, and Yuki needs no `[data-theme]` selectors for them. In TypeScript:

```ts
app.addEventListener("hostcontextchanged", (changed) => {
  if (changed.theme) applyDocumentTheme(changed.theme);
});
await app.connect();
const initial = app.getHostContext();
if (initial?.theme) applyDocumentTheme(initial.theme);
```

She keeps `<meta name="color-scheme" content="light dark" />` in the document head, since it covers the first paint before the script runs.